**`/plugin validate` and `/plugin tag` in Claude Code**

`/plugin validate <path>` prints the validation result inline in an interactive Claude Code terminal session. `/plugin tag` creates the release tag the same way `claude plugin tag` does in the shell.

```text
/plugin validate <path>
/plugin tag [path] [--push] [--dry-run] [--force]
```

The tag command accepts `--push`, `--dry-run`, and `--force` or its short form `-f`. Given any other flag or an extra argument, Claude Code prints usage instead of creating the tag.